**Deploying through `org-plugins/`: three steps**

Deployment through `org-plugins/`, the system-wide organization plugins directory of Claude Desktop on 3P, goes as follows:

1. Create the directory on each device, and let only administrators change it.
2. Copy each plugin's folder into the directory with an MDM (device management) or software-distribution tool.
3. Relaunch Claude Desktop.

After the relaunch, the plugin is listed on the **Plugins** page, where users install it themselves. The exception is a plugin that is set to install automatically.